PgUp and Home, as of Claude Code 2.1.332, go to No on destructive questions, one example being `/clear` from an agent's view. That release also changed `/feedback` drafts in the terminal. They now open on "Not now", which sits above two separate rows: one to send the report alone and one to send it with the transcript.